**Undeliverable peek replies (Claude Code v2.1.290)**

A peek reply, the message you send while checking on a background session in Claude Code's agent view (research preview), sometimes can't be delivered. Version v2.1.290 stopped saving such a reply for the session's next restart in two cases. The first is a reply that starts with `/`. The second is a reply that answers a question with predefined choices while the session's process is running. On v2.1.290 and later, don't count on either kind being held until a restart.